**`A message is still queued` and `A /clear is still queued`**

These two Claude Code messages appear in VS Code when you rewind code. `A message is still queued` refers to a waiting message, and `A /clear is still queued` refers to a waiting `/clear` command. Both are handled the same way: stop Claude first, then follow the rest of the message that Claude Code displayed.